**I copied an ID out of Boto3's `list_foundation_models` and got a 400 about on-demand throughput when I invoked Claude on Amazon Bedrock. Isn't that list the set of callable IDs?**

Not quite. That Boto3 (Python) call returns base model IDs. This script prints them for all Claude models available through Bedrock:

```python
import boto3

bedrock = boto3.client(service_name="bedrock")
response = bedrock.list_foundation_models(byProvider="anthropic")

for summary in response["modelSummaries"]:
    print(summary["modelId"])
```

A base ID looks like `anthropic.claude-opus-5`, with no prefix. In most AWS regions, a `bedrock-runtime` request that passes it bare fails with HTTP 400. Pass an inference profile ID instead, meaning a prefix, a period and the base ID, as in `global.anthropic.claude-opus-5`. The AWS CLI command `aws bedrock list-inference-profiles --region us-west-2` prints those IDs; put your own region in place of `us-west-2`.